`inference_data_privacy.transcripts_storage` is the Claude Admin API counterpart of the Claude Console setting **Safety Case and Transcript storage**. For Enterprise Frontier Safeguards (EFS, beta), give it type `external` and the same ID used in `safeguards_storage`, the field for Sealed Safety Data. Transcripts and Safety Cases then go to your customer-owned Amazon S3 bucket, which must be one that can receive them. Both storage fields may be set in one request, and Anthropic stops the whole request when a check on either of them fails.